**Secret rotation: immediate cutover, late arrivals**

Rotation of the Inference hooks signing secret takes effect as an immediate cutover, but traffic signed the old way doesn't vanish at that instant. For about a minute afterward, the AI security server can still receive requests signed with the previous secret, in addition to anything that was already in flight. That server is the HTTPS service Anthropic calls for allow or deny verdicts on behalf of a Claude Enterprise organization. During the switchover it should treat a signature from either the old or the new secret as valid.